**Does the second backup need approval from the first?**

It doesn't. In a Claude API `fallbacks` list, the model originally requested decides whether each entry qualifies, whatever its position. Lack of access disqualifies an entry too, even when that model would otherwise be allowed. The same restriction reaches a retry that you write yourself, but only when it sends a credit token to redeem fallback credit; with no token, any model can receive the retry. The models that pass these checks are called the requested model's permitted fallback models.